A release coordinator at an online retailer notices that a bot's dependency update and a colleague's unfinished change both show a passing security check, and she wonders whether anything was examined. Her team uses the sample workflow for the GitHub Action of the Claude Security plugin for Claude Code, whose pull request review was announced in beta on Nov 24, 2026. With that sample workflow, Anthropic says, Dependabot pull requests pass with no scan. Draft pull requests from a branch of the team's own repository also pass with no scan until they're marked ready for review. In both of her cases, the pass means the plugin skipped the scan. Her colleague's draft stops being exempt once it is marked ready for review.